# Timeline of One Salesforce Read: Are the Meeting Participants on the Deal?

This sequence traces a single check made by the `crm-autopilot` skill in Anthropic's small-business plugin: whether the people in an email or meeting are on a Salesforce Opportunity.

**Beforehand: the connection.** The business owner adds Salesforce's Headless 360 server as a custom connector. The plugin manifest does not include it, since the server has a per-org address and its own OAuth client. The server offers four tools, `discover`, `describe`, `dispatch_readonly` and `dispatch`, and each step of the skill passes through them in three beats.

**Beat one: `discover`.** The need is stated in plain words. The skill's own examples are "find a contact by email", "open opportunities with no recent activity" and "log a completed call". The tool answers with ranked operations, and one is picked.

**Beat two: `describe`.** The chosen operation's parameters and any ordered steps are read before the call is made. The skill forbids skipping this, because the parameter names are the operation's own and not those of the skill's reference file.

**Beat three: the call.** This check changes nothing, so it goes through `dispatch_readonly`, the tool for any read. The data sits in `OpportunityContactRoles`, which is a child object of the Opportunity and not one of its columns, so it is fetched with a subquery:

```sql
SELECT Id, (SELECT ContactId, Role FROM OpportunityContactRoles) FROM Opportunity WHERE Id = ...
```

The `ContactId` and `Role` values selected here let the skill check the participants against the opportunity. The other dispatch tool, `dispatch`, plays no part, because it is kept for the one write the owner approved.